**The `spend_limit` field in an approve response**

`spend_limit` is an extra field returned by the approve endpoint for spend limit increase requests in the Claude Enterprise Admin API (public beta, for Enterprise plans with usage credits enabled). The response is the `spend_limit_increase_request` object with `status: "approved"`, and `spend_limit` holds the per-user SpendLimit that the approval wrote:

```json
"spend_limit": {
  "type": "spend_limit",
  "id": "spl_01RsTuVwXyZaBcDeFgHiJk",
  "created_at": "2026-05-11T10:05:02Z",
  "updated_at": "2026-05-11T10:05:02Z",
  "scope": { "type": "user", "user_id": "user_01AbCdEfGh" },
  "amount": "75000",
  "currency": "USD",
  "period": "monthly"
}
```

Its `id` starts with `spl_`, and `scope` has type `user`.